A game studio's tools developer tries to change the spending cap on an agent session that writes test scenarios. The new amount is well above what has been spent, yet the request is rejected with the reason `model_not_budgetable`.

The cause is pricing, not the amount. On the Claude API's beta Managed Agents endpoint Update Session (`POST /v1/sessions/{session_id}`), the `budget` parameter sets an enforced spend ceiling, and every model the session can run must have a public list price. If even one of those models has none, the request is rejected with this reason.

The developer should check all of the models that the session is able to run, not only the one used most recently. Omitting `budget` from an update preserves the existing budget, so he can leave it out when changing other fields such as `title`.